If `thinking` blocks are being invalidated because an application edits its conversation history on the Messages API, the work is to locate the edits responsible, measure them and correct them. Claude has dedicated guidance for that job in the `claude-api` Agent Skill. It is reached through the subcommand named `preserved-thinking-migration`:

```text
/claude-api preserved-thinking-migration
```